**Going through sessions chronologically**

A job that processes Claude Managed Agents (beta) sessions in the sequence they were created has to reverse the default, because `GET /v1/sessions` starts from the most recent one (`desc`). Sorting oldest first takes `order=asc`. Every follow-up request that passes a `page` cursor must keep that same sort direction, or the API responds with a 400 error. The number of sessions returned per request is a separate setting, controlled by `limit`.